Every Friday, Luis tidies his repository by removing extra checkouts with `git worktree remove`. One week he removed a directory in which Claude was still refactoring, in a conversation he had sent off to continue on its own.

Luis had backgrounded that Claude Code session, which can be done with `←` or `/background` and leaves the conversation running without a terminal attached. Before Claude Code v2.1.248, backgrounding released the `git worktree lock` on the session's worktree (its separate checkout of the repository). Cleanup or `git worktree remove` could then remove the worktree under the running session.

Claude Code v2.1.248 made a session backgrounded with `←` or `/background` hold that lock on its worktree while it runs. With that version or later, Luis's running sessions keep their worktrees locked, and agent view (`claude agents`, research preview) shows him which ones are still working.